One class per role is how v2 of the Claude API Ruby SDK (API version `2026-10-21`) models typed messages. A user turn is an `Anthropic::UserMessageParam`, an assistant turn is an `Anthropic::AssistantMessageParam`, and a system message is an `Anthropic::SystemMessageParam`. The name that covers all three is `Anthropic::MessageParam`, now a union. On the beta side, `Anthropic::Beta::BetaMessageParam` unites three role classes in the same way. Hash-style messages need no edit in the upgrade.